**What most affects a long-running computer use agent's cost and latency?**

Few optimizations change the cost and latency of a long-running computer use agent as much as controlling what stays in its context, Anthropic found. Three techniques stack together for this. Cache breakpoints are placed deliberately, old screenshots are pruned in a way that leaves the cache intact, and history is summarized if pruning falls short. Together they hold the token total within bounds and keep prompt caching working. Anthropic groups them as context management in its May 13, 2026 article "Best practices for computer and browser use with Claude."